**What should an admin read before enabling HIPAA readiness, given that toggles can usually be flipped back?**

This one can't be. On Claude Models on Google Cloud (Anthropic managed), the configuration is permanent once HIPAA readiness is enabled, and an administrator can't disable it. It applies to the whole organization, and it doesn't carry over from another Anthropic organization.

Before enabling it, check two things: the feature eligibility table, and the description of what HIPAA readiness does not cover. The HIPAA Implementation Guide at https://trust.anthropic.com/resources gives the requirements, the covered features, and what to confirm with your Anthropic account representative.